`$ANTHROPIC_CONFIG_DIR` is the location under which Claude's `ant` CLI stores the credentials that an interactive sign-in produces. Its default differs by operating system. The credentials come from this command:

```bash
ant auth login
```

Running it opens a browser-based OAuth flow against the Claude Console. Once the CLI has saved the result, you can call the Claude API from your own machine. This kind of sign-in is meant for local development and scripting.